`task-budgets-2026-03-13` is the beta header for task budgets in the Claude API. Leave it off any message thread that uses the `compact_20260112` edit, which turns on beta threshold compaction (automatic summarizing at a token trigger). When the header is present, the `compaction` block holding the summary might carry a value in `encrypted_content`. A thread create request containing such a block is served, but the API does not store it. For a conversation that requires task budgets, omit the `thread` field and send the conversation that way.